Claude Opus 4.8 leans toward a direct, opinionated tone, and a prompt can adjust this for products whose voice is warmer or more conversational. Add an instruction such as the following, which sets the tone and also asks the model to recognize how the user framed the question:

```text
Use a warm, collaborative tone. Acknowledge the user's framing before answering.
```